# Questions about the three POST endpoints for user profiles

The beta User Profiles API on platform.claude.com has three operations that use the POST method. A user profile stands for an end customer of a platform, and the path determines which operation runs.

```
POST /v1/user_profiles
POST /v1/user_profiles/{user_profile_id}
POST /v1/user_profiles/{user_profile_id}/enrollment_url
```

**Which call registers a new end customer?**
The first one, Create User Profile. It registers one of the platform's end customers.

**What does the platform get from registering?**
It gets an ID. The platform sends this ID on the requests that it makes for that customer.

**How are a profile's details changed?**
Update User Profile does this, and it is the second call above. It shares its method with the create call, and the `{user_profile_id}` in the path identifies the profile to change.

**Must an update include every field?**
No. Fields that the platform does not send are left as they are, so an update can carry only the details that need changing.

**What is the third call for?**
It is Create Enrollment URL, and it makes a link. That link sends the profile's end customer to the Verification Portal from Claude Platform on AWS.

**Who is the enrollment link meant for?**
The platform makes the call, and the link is for the end customer represented by the profile named in the path.